A developer building an internal cost dashboard for a travel-booking chatbot hard-coded one rule: reused prompt text is billed at a tenth of the normal input price. The dashboard's estimates for traffic on Claude Opus 5.5 look too high.

The culprit is the single multiplier. In prompt caching, the price of a cache read is a share of the model's base input price, and that share differs by model:

- 2.5% on Claude Fable 5.2, Claude Mythos 5.2, Claude Fable 5.1, and Claude Mythos 5.1
- 5% on Claude Opus 5.6, Claude Opus 5.5, Claude Sonnet 5.6, and Claude Sonnet 5.5
- 10% on other models

For Claude Opus 5.5, 5% of the $4 input price gives $0.20 per million tokens, half of what the dashboard assumed. The fix is to look up the cache read rate by model instead of applying one constant.